Keeping prompts and outputs inside a company's AWS boundary while people use the Claude desktop app is possible, according to Anthropic, when the app is pointed at the company's own Amazon Bedrock. What users send and what Claude returns then remain within that boundary. Anthropic lists this setup among its four routes to Claude on AWS under the name Claude Desktop on Amazon Bedrock.